Auto-memory loading in Claude Code was improved in version 2.1.284 (September 28, 2026). The change applied to `MEMORY.md` and to recalled memory notes. Two kinds of content in them are neutralized before they reach Claude: invisible characters, and tags that imitate Claude Code's own markup.